**From token counts to dollars per eval run**

When a user asks what an eval on their Claude API app will cost, guessing is unnecessary, since results record token consumption in `usage` fields. Add those fields up over every case and apply the per-token prices. A model-graded eval also spends tokens on its judge calls, and these belong in the sum. With no recent results file available, a small sample run provides the data. The product is the cost of one pass at one rep, a single repetition of the full case set.